Getting Python code onto serverless GPU or CPU, repairing or drafting a `cerebrium.toml` file, picking hardware and a region, and calling a deployed REST, streaming or WebSocket endpoint are all Cerebrium tasks handled by the same skill. That skill is intended for any Cerebrium task, not only these examples. It is named `cerebrium` and ships inside the Cerebrium Skills plugin listed in the Claude marketplace.